# Field notes: the same coding agent on five Claude models

An agent that edits code through tools needs an effort level, the Messages API value `output_config.effort` that decides how many tokens Claude spends. The right first value differs by model.

**Claude Opus 4.7 and Claude Opus 4.8.** Begin at `xhigh`, and write it into the request. Left unset, effort falls to `high`, and a supplied value overrides that. The advice for Claude Opus 4.7 extends to Claude Opus 4.8.

```python
response = client.messages.create(
    model="claude-opus-4-8",
    max_tokens=limit,
    output_config={"effort": "xhigh"},
    messages=messages,
)
```

In this Python call, `limit` should be large at `xhigh`.

**Claude Opus 5.** All five levels are supported, and `high` is the default. Demanding coding and agentic work can climb to `xhigh`, while `max` suits a task worth unconstrained token spending. For saving tokens and time, reach freely for `low` and `medium` wherever evals show no loss in quality.

**Claude Opus 5.5.** Start at `medium`. Adaptive thinking cannot be turned off, so effort is the primary handle on reasoning depth and request cost. Claude Sonnet 5.6 also thinks adaptively at all times and is steered the same way.

**Claude Haiku 5.5.** Although built for high-volume, latency-sensitive classification, extraction and routing, it accepts all five levels and starts agentic coding at `medium`. Longer agent tasks, knowledge work and strict instruction following belong at `high`. The `low` level is fastest and cheapest and fits chat, short tool tasks and simple high-volume requests. Given a long agent prompt at `low`, the model more often stops early or skips a search or check.